**Briefing: The Three EFS Guarantees and When They Start**

Enterprise Frontier Safeguards (EFS) is an Anthropic offering, in public beta as of November 23, 2026, in which automated safety monitoring looks for patterns of misuse across many requests to Claude. The customer brings their own storage for inputs and outputs. Anthropic attaches three guarantees to this arrangement.

**Zero data retention.** Neither Anthropic nor the customer's cloud provider retains the data. Inputs and outputs are deleted promptly after they are written to the customer's storage, so no copy stays with Anthropic or the cloud provider once delivery is complete. Access policies and audit logging are configured by the customer, who also encrypts safety data with their own keys.

**No operator human review.** Personnel at Anthropic and personnel at the cloud provider do not access the customer's inputs and outputs. Automated safety monitoring is the only thing that can access this data.

**No training on customer data.** Anthropic states that inputs and outputs serve one purpose, automated safety monitoring, and are never used to train models or classifiers.

**The condition on all three.** These guarantees apply only once EFS is live with the customer's own bucket. On the Claude Platform, a newly added bucket usually takes effect within 10 minutes, although it can take longer. During that interval data might go to Anthropic-managed storage, so adding a bucket does not by itself mark the moment the guarantees begin.